**Q: How will the MCP infra group know whether its automation helped at all?**

By measuring. One success criterion of the Model Context Protocol (MCP) Infrastructure Working Group is that routine requests take less time and require fewer manual steps. The group measures both quantities, time taken and number of manual steps, before automation and again after it.

Taking the measurement on both sides gives a baseline to compare against. For a routine request that the group automates, success means the later figures show a faster turnaround and fewer steps done by hand than the earlier ones. This criterion is one of several that the group's charter sets for judging its work.